Gabriel, a systems administrator who recently started working with NVDA, hears Claude Code ask a simple question that needs only agreement or refusal. From habit he presses the arrow keys to move between two choices, but there is no highlighted choice to move.

He has screen reader mode on, Claude Code's opt-in plain-text interface for screen readers. In this mode, yes-or-no prompts ask for a typed answer instead of showing a two-option menu. Gabriel types `y` to agree or `n` to refuse, then presses Enter. The full words `yes` and `no` also work.

Other menus behave differently. Those normally navigated with arrow keys, permission prompts among them, become numbered lists ending in a `Select with numbers` prompt, where he types an option's number and presses Enter. He can confirm the mode is active from the first line at startup, such as `[Screen Reader Mode: on via env]`.